The permissions policy of an IAM assumed role sets which Claude models its users can call in Claude in Amazon Bedrock (`bedrock-mantle`). An administrator grants one action in that policy and scopes it to the ARNs of the allowed models only:

```
bedrock-mantle:CreateInference
```

This policy is separate from the role's trust policy, which names the identity provider (SAML, OIDC or AWS Identity Center). The trust policy concerns who assumes the role, and the permissions policy concerns which models the role reaches.